On the train home, Felix checks a running Claude Code session from his phone and turns its reasoning down to finish some small edits. He worries that tomorrow's sessions at his desk will inherit the change.

They won't. The control he used sets the effort level, which governs how much Claude reasons. A level picked from the effort control on a phone or browser connected through Remote Control applies to that session only.

The same holds for his nightly script. When a level is set with `/effort` in a `-p` run, Claude Code's non-interactive mode, it applies to that session alone. To change his saved default, Felix uses an interactive session on his machine and presses `Enter` in the `/effort` slider or `/model` picker on `low`, `medium`, `high` or `xhigh`.